**Our HTTP library retries every 503. Is that fine for `deletion_not_run` from the Compliance API?**

Only when the response permits it. `deletion_not_run` is the `error.details.error_code` on the 503 returned when a project or file delete in the new projects experience could not run. Read the `x-should-retry` response header before resending:

- `true`: retry with exponential backoff, and expect that the condition may last a while.
- `false`: stop, since another attempt gets the same response.

Configure the library to suppress retries on `false`. Keep in mind that an earlier call might already have deleted the project. If the content still needs deleting, contact your Anthropic representative and include the `request-id` response header.